check-my-stack is a skill in the KitScout plugin on the Claude Marketplace. According to its description, it checks the user's installed agent tools, meaning MCP servers and Claude Code plugins. It looks for the ones that fail to connect on the user's machine and for those that are archived, deprecated, renamed, abandoned or down. The skill also suggests replacements.